**The right model for each step**

A user sees a single experience while each step behind it goes to the model suited to it: that is how Anthropic characterizes an app that splits work between Apple's on-device models and Claude. Anthropic offered this description on June 8, 2026, when it announced the Swift package that lets developers call Claude through Apple's Foundation Models framework.